# Decision Guide: linkedin-ads, meta-ads or tiktok-ads

The Social Ads by OG plugin in the Claude marketplace is divided by platform into six components: `linkedin-ads`, `meta-ads`, `pinterest-ads`, `reddit-ads`, `snapchat-ads` and `tiktok-ads`. Its listing describes each as working "with Opus Growth". This guide matches common needs to three of the six, using the capabilities that the listing names.

**You want to target people by their work.** Use `linkedin-ads`. It covers targeting by job title, function, seniority, industry and company.

**You want ads tied to messaging.** Two components apply. The `meta-ads` component, which serves Facebook and Instagram, handles click-to-WhatsApp, Messenger and Instagram Direct ads. The `tiktok-ads` component handles direct message and WhatsApp ads.

**You want to collect leads.** Lead forms are listed under both `meta-ads` and `tiktok-ads`.

**You are working with posts.** TikTok's component creates Spark ads from existing posts. Meta's covers Instagram post ads. LinkedIn's covers Company Page posts and dark posts, along with sponsored content and text ads.

**You need pixels.** The Meta entry names pixels and conversions, and the TikTok entry names pixels and events.

**You need other platform features.** Audiences are named under `meta-ads`. Video and image uploads, identities and Smart+ are named under `tiktok-ads`.

The names of the account levels change from one platform to the next. LinkedIn has campaign groups and campaigns, which the listing glosses as ad sets. Meta has campaigns, ad sets and ads. TikTok has campaigns, ad groups and ads.